`ref` and `sha` pin the source of a plugin's marketplace entry in Claude Code. An author who offers an earlier compatible release, for users whose Claude Code version is outside the newest release's `engines` range, should omit both. When the source is a relative path such as `"./"`, the author should also tell users to add the marketplace's git repository with no ref such as `#stable`. Those users need Claude Code v2.1.323 or later.

```bash
claude plugin marketplace add your-org/your-marketplace
```